**How low can I set the token count that kicks off server-side compaction? My 0.x tool runner config compacted at 40,000, and I'm moving to the `anthropic` Python SDK 1.x.**

The floor is 50,000, which is the API minimum, so your 40,000 has to be raised to 50,000. That number goes in the `value` field of the trigger, which takes over from the 0.x `context_token_threshold`. The setting is a beta and travels with `betas=["compact-2026-01-12"]`:

```python
runner = client.beta.messages.tool_runner(
    ...,
    betas=["compact-2026-01-12"],
    context_management={"edits": [{"type": "compact_20260112", "trigger": {"type": "input_tokens", "value": 50_000}}]},
)
```

An old threshold at or above the minimum carries over as it is. A runner that used 100,000 would write `"value": 100_000` in the same place.